**I've been around the MCP community a long time and contribute on behalf of my employer. Does seniority get me promoted?**

Tenure alone does not. The Model Context Protocol contributor ladder in SEP-2148 (created 2026-01-15, Final, a historical record of the accepted design) follows four guiding principles:

- **Earned Trust:** advancement rests on meaningful contributions aligned with project goals, good judgment and sustained engagement.
- **Multiple Growth Pathways:** code, specification work, documentation and community building all lead upward.
- **Transparency:** the criteria for advancing are explicit and consistently applied.
- **Alignment With MCP Goals:** each individual must show commitment to advancing and evolving MCP project components beyond their employer's interests.

The first and last principles apply most directly to you: what counts is the substance of your work and a commitment to MCP that extends past what your company needs.